**Q: Claude just proposed three cleanup jobs at once in my Claude Desktop Code session. I assume I have to launch them one by one and wait for each to finish?**

You don't. On the current layout of the Code tab, when Claude suggests more than one task together, a **Start all** button gives each task its own session, so they run in parallel. Your three cleanup jobs would become three sessions.

If you'd prefer not to open new sessions, click **Do it here**, which sends the suggested work to Claude as a message in the session you're already in. These buttons are available in local, SSH, and cloud sessions. The current layout is the one that shows the environment selector under the prompt box.